**`decode-token` and `act.sub` for creator-scoped credentials**

`self-hosted-runner decode-token`, piped through `jq`, yields `act.sub`, the stable Anthropic user ID of a session's creator. A wrapper script in a Claude Code self-hosted environment (public beta, Team and Enterprise plans) trades that ID for short-lived AWS credentials through its own helper, exits 1 when either step fails, and then execs into Claude Code. Behind a self-hosted Agent Proxy, the runner must register directly.

```bash
#!/bin/bash
CREATOR_SUB=$("$CLAUDE_RUNNER_CLAUDE_BIN" self-hosted-runner decode-token \
 | jq -re '.act.sub // "" | select(startswith("user:"))') \
 || { echo "decode-token: verification failed or no human creator" >&2; exit 1; }

creds=$(your-sts-helper assume-role --subject "$CREATOR_SUB") \
 || { echo "credential exchange failed" >&2; exit 1; }
eval "$creds"

exec "$CLAUDE_RUNNER_CLAUDE_BIN" "$@"
```